Once a workspace's **AWS region** is set on Claude Platform on AWS, it stays fixed, so the choice deserves attention at creation time. `us-east-2` is optional, and Anthropic suggests it as a way to avoid paying for network transfer. The advice concerns the workspace you make for Enterprise Frontier Safeguards (beta), which should be a fresh one rather than any workspace you already run.